**We're copying beta testers from our test OAuth app to the production one. Will their Claude user IDs carry over?**

*We stored `sub` for each tester.*

They won't match. In Sign in with Claude (itself a Beta Service), the ID token's `sub` claim is stable for one person signing in to one OAuth app, and every other app receives a different `sub` for that same person. Your own test and production apps count as separate apps, so a tester's first production sign-in presents a new `sub`. Within a single app, `sub` is the right lookup key: find the account by it, not by email address, and when an account has it, start your own session for the user. A new `sub` leads to the check for an existing account with the same email address.